HTTP 404 on a continue request can mean that the Claude API served the previous message thread request but never stored it. With threshold compaction (beta, `compact_20260112` edit), this might happen if the `compaction` block isn't in an `assistant` message with no messages before it, or if the request ends with an `assistant` message containing anything besides the block. It does happen when a create request keeps the messages before a block that has a summary, and the response gives no notice.